Inheriting a spreadsheet-plugin project, a new maintainer finds scattered prompt fragments telling the Claude Haiku 4.5 coding agent when to ask a stronger model for help. He wants one coherent text.

For the advisor tool (beta, tool type `advisor_20260301`), where an executor model consults a higher-intelligence advisor model, Anthropic's Haiku coding block is that single text. It takes the place of the separate timing and advice blocks and contains four things:

1. Call timing: before substantive work, when stuck, when changing approach, and when the task seems complete.
2. How to treat the advice: give it serious weight and reconcile conflicts.
3. An instruction to consult on design, architecture, and risk questions where no file is touched.
4. A Hard rule requiring a consult before the first `write_file`, `edit_file`, or state-changing bash call.

It fits predominantly coding or write-task workloads and costs accuracy on lookup-heavy ones.